Seeing what Claude is doing in its code sandbox, halting it midway, auditing its actions, and switching the capability off entirely are all open to Claude users. Visibility comes from user-friendly summaries that Claude gives of its actions, and Anthropic recommends monitoring the work as it happens. These controls are among the mitigations against hidden malicious instructions in files or websites, applied in line with Anthropic's safe and trustworthy agents framework to the Claude feature named code execution and file creation.